Having to explain yourself a second time when a conversation turns into a task is the problem that Claude's carry-over of remembered information addresses. Whatever Claude has remembered during chat comes along when the user goes into Cowork in the cloud. The feature responsible is Claude's Memory, as described in the Claude changelog.